Cursor is an AI-native coding platform that helps engineers, along with less technical builders, ship quality code through agents. Michael Truell is its co-founder and CEO. He started coding at age 12, and Anthropic's Problem Solvers page says he fell in love with building without barriers and that Cursor exists to give that feeling to everyone who writes code.